**`CLINotFoundError` in the Python Agent SDK**

`CLINotFoundError` is the error that the Python Claude Agent SDK raises when it cannot find a `claude` executable. The SDK needs that executable because it launches the Claude Code CLI, the command-line program, as a subprocess. The failure appears at the point of connecting, and it counts as a CLI startup problem. Its message begins with `Claude Code not found`.